`vendor-ai-review`, a skill in Anthropic's claude-for-legal repository, treats each handoff between layers of an AI vendor stack as a flow-down risk. Flow-down means passing a contractual commitment on to the providers further down the stack. In the skill's example, the end-user SaaS application (layer 1) promises "we won't train on your data." That promise means nothing, the skill says, if the terms of the model provider (layer 3) say otherwise and the SaaS vendor never flowed the commitment down.